**The Activity Feed's part in resolving organization, role, and group 404s**

The Activity Feed is one of two checks for a 404 `not_found_error` from the Claude Compliance API's organization, role, or group endpoints. The first check is the list endpoint that corresponds to the kind of record: confirm that the `org_uuid`, `role_id`, or `group_id` you sent appears there. Then reconcile the ID against recent organization, role, or group activities in the Activity Feed. Roles and groups can be deleted and organizations can be unlinked from the parent tree, so an ID that was once valid may no longer match a readable record.